**Commands blocked by a settings file with a trailing comma or comment**

If Claude Code started blocking commands after an update, a settings file with a flaw may be the cause. Claude Code 2.1.359, dated January 5, 2027, marked this as a breaking change: when a file holds a trailing comma, a comment or some other mistake, its deny rules, ask rules and `sandbox` rules became able to apply. To find the affected files and correct them, run `claude doctor`.